**Q: My Python Claude Agent SDK tool has an argument that should only accept "celsius" or "fahrenheit". A schema like `{"unit": str}` can't express that. Am I stuck?**

You aren't. Besides the short dict that maps names to types, the `@tool` decorator accepts a full JSON Schema dict directly. Reach for it whenever you need enums, ranges, optional fields, or nested objects.

```python
from typing import Any
from claude_agent_sdk import tool


@tool(
    "set_unit",
    "Set the temperature unit",
    {
        "type": "object",
        "properties": {
            "unit": {"type": "string", "enum": ["celsius", "fahrenheit"]},
        },
        "required": ["unit"],
    },
)
async def set_unit(args: dict[str, Any]) -> dict[str, Any]:
    return {"content": [{"type": "text", "text": f"Unit: {args['unit']}"}]}
```

The JSON Schema goes in the same third position that the short dict would occupy.